The `smb-onboard` checklist, from Anthropic's Small Business plugin, has a shorter form of its seven-question interview for owners who are short on time. It compresses to questions 1, 3 and 4: industry and business type, top three headaches, and tools already in use. Those three are kept because they feed the most downstream skills. Any skipped question keeps its default, so output format stays at visual pages.